# Target stack and legacy stack in `modernize-transform`: a comparison

Step 0 of the `modernize-transform` command, from the Code Modernization plugin in Anthropic's claude-plugins-official repository, checks two toolchains and treats them differently.

| | Target stack | Legacy stack |
|---|---|---|
| Status | Required | Advisory, never a blocker |
| Check | Runtime, package manager and test framework must respond | A syntax-only compile of the module is attempted |
| On failure | Stop and say what to install | Continue with trace-based tests |

For the target stack, the checks are `java -version` and `mvn -v`, `node -v` and `npm -v`, or `python3 -V` and `pytest --version`. A failure ends the run with a pointer to `/code-modernization:modernize-preflight $system $target_stack`, since presenting a plan at that point would only postpone the problem.

The legacy stack gets more latitude because legacy code often cannot build locally by nature. CICS and IMS programs have no local translator, and their real runtime is a mainframe that is not at hand. When the code cannot build, dual execution (running old and new side by side) is off the table. The tests assert instead against recorded traces and golden-master fixtures: real production outputs, captured reports and examples confirmed by a subject-matter expert (SME). Claude is told to disclose this in the plan and in `TRANSFORMATION_NOTES.md`, so reviewers know how strong the proof is.

Where the old system can run, limits apply. Baselines, meaning recordings of legacy behavior, come from the code running on the local machine or against a test environment the person named. Calling a production or third-party service, registering an account, or sending or changing real data is forbidden unless the person approved that exact target in the plan.